**Why Claude Desktop reads organization plugins from `Program Files` and needs `root` ownership on macOS**

On Windows, Claude Desktop on 3P looks for organization plugins under `Program Files` and not under `ProgramData`, so that nobody except an administrator can create or change the folder. A Mac needs equivalent protection: `root` should own the folder, all of its contents, and the parent `Claude` folder, none of which should be writable by group or others. The reason is the same on both platforms. Whenever the folder exists, the app regards it as provisioned by an admin. The folder is `org-plugins/`, the organization plugins directory.